**Longhand message content for Claude cache breakpoints**

The longhand form of a Claude message writes `content` as a list of blocks, and it is required for adding a prompt caching breakpoint, the `cache_control` marker that says where cached content ends. The shorthand form, where `content` is a plain string, cannot carry one. Both forms in Python:

```python
# Shorthand - can't add cache breakpoints
user_message = {
  "role": "user",
  "content": "Hi there!"
}

# Longhand - required for cache breakpoints
user_message = {
  "role": "user",
  "content": [
    {
      "type": "text",
      "text": "Hi there!",
      "cache_control": {
        "type": "ephemeral"
      }
    }
  ]
}
```

The sample text shows the structure only, since it is far below the minimum cacheable length.